A data engineer named Tobias watches a teammate get a chart drawn in Claude Code. He runs `/plugin` on his own machine, searches for `cc-plugin-easel`, and finds nothing.

That name belongs to Claude Code's built-in charts mod, a plugin that gives Claude a tool for drawing charts. It is on only in sessions that meet its requirements, so a missing match suggests that one of them may be unmet. The requirements include these:

* **Sign-in**: a claude.ai subscription.
* **Version**: Claude Code v2.1.321 or later, or v2.1.326 or later for Team and Enterprise.
* **Platform**: macOS, or Linux outside WSL.

Tobias should also confirm that he searched the right tab. It is the **Built-in** tab, or the **Installed** tab on versions before v2.1.333.